**Q: League's "Accelatron" was basically an AI hackathon, right?**

League's CTO and co-founder, Dan Galperin, rejected that label: "It was not a hackathon." The Accelatron was a 48-hour company event that the healthcare company League held in March, described in Anthropic's Claude Enterprise case study. Galperin summed up the assignment: "The brief was: go into your backlogs, take real problems, and see if you can get from the backlog to production in 48 hours." Teams shipped real fixes and features that week. The case study calls the event the forcing function for League's change and says it set the expectation that this pace was the new normal.